**Q: My MCP booking tool rejects dates when the office is closed. Should the error tell Claude to pick some other day on its own?**

No, that decision belongs to the person using Claude. Only the staff member who asked for the room knows which other day would work. When an MCP tool failure depends on the person's choice, the error message should tell Claude to ask that person:

```plaintext
The office is closed on January 1. Ask the staff member to choose another day.
```

The message keeps the two parts that every MCP tool error needs. "The office is closed on January 1" says what went wrong, and "Ask the staff member to choose another day" gives Claude its next step.